**A bundle rule that stops blocking**

A Claude Tag bundle rule that blocks requests based on a header's or query parameter's value can stop working once that value is masked. Anthropic's request check sees the placeholder `redacted-by-agent-proxy` instead of the real value, the comparison no longer matches, and the rule ceases to block those requests. The cause is redaction in Claude Code's self-hosted Agent Proxy, so any value your bundle rules compare should be left out of `SELF_HOSTED_AGENT_PROXY_REDACT_HEADERS` and `SELF_HOSTED_AGENT_PROXY_REDACT_QUERY_KEYS`.